Running `/clear` in a Claude Desktop Code session stopped being a one-way step on 2026-12-10. Messages from before the command could be recovered from v19.9903.0 onward, and a restart in between did not prevent the recovery. That release delivered the ability as a pair of actions named Undo clear and Redo clear.